**Q: Before I read about their Claude project, could you give me some background on NRI? Where did the company come from and what does it do?**

Nomura Research Institute (NRI) was created by a merger of two organizations, as Anthropic's case study on the firm recounts. One was Nomura Research Institute, Japan's first private think tank, established in 1965. The other was Nomura Computer Systems, which introduced Japan's first commercial computers. The case study credits NRI with nearly 60 years of history. The firm provides services and solutions across four business segments: Consulting, Financial IT Solutions, Industrial IT Solutions and IT Platform Services. Its Claude project uses Claude in Amazon Bedrock to analyze complex Japanese documents for clients.